Finding a batch that was submitted twice by accident and then stopping the duplicate takes two operations on Claude API Message Batches: enumerate and cancel. In Ruby, the loop over existing batches is `client.messages.batches.list.auto_paging_each`. Once the unwanted batch is identified, its ID goes to `client.messages.batches.cancel`.

```ruby
client.messages.batches.list.auto_paging_each do |b|
  puts "#{b.id} #{b.processing_status}"
end

client.messages.batches.cancel(duplicate_id)
```

The variable `duplicate_id` holds the ID of the Message Batch to stop.